To get the `/status-report` command for writing leadership updates, a user first adds Anthropic's plugin marketplace and then installs one plugin from it:

```bash
claude plugin marketplace add anthropics/knowledge-work-plugins
claude plugin install operations@knowledge-work-plugins
```

What these two steps install is the Operations plugin. Its main target is Cowork, the agentic desktop application from Anthropic, although Claude Code can also run it.